The `group_by[]` parameter names the dimension by which `/v1/organizations/usage_report/messages` groups its results. Paired with `bucket_width=1d`, `group_by[]=model` gives daily usage by model. Repeat the parameter to group by several dimensions at once:

```bash
curl "https://api.anthropic.com/v1/organizations/usage_report/messages?\
starting_at=2026-02-01T00:00:00Z&\
ending_at=2026-02-08T00:00:00Z&\
group_by[]=inference_geo&\
group_by[]=model&\
bucket_width=1d" \
  -H "anthropic-version: 2026-10-21" \
  -H "x-api-key: $ANTHROPIC_ADMIN_KEY"
```

The endpoint is part of Claude Platform's legacy Usage and Cost API for Claude Console organizations. New integrations should use the Usage and Cost Analytics API (beta).